Compaction summaries, calls to the advisor tool, and attempts that precede a server-side fallback are extra model calls within a Claude API request. None of them shows up in the response's `output_tokens` total or in its `thinking_tokens` count, so reading those two numbers alone misses them. How much thinking such a call used isn't broken out either. The place to find these calls is the list of entries in `usage.iterations`.